Months ago, real estate agent Fiona dismissed a prompt in a hurry and refused Claude access to her calendar. Now she wants it to find free slots for showings.

Claude for Android's app permissions can be managed at any time in the device settings. Fiona goes to Settings > Apps > Claude > Permissions, where permissions are listed under **Allowed** and **Not allowed**. She opens the calendar permission to change it. The choices are "Allow only while using the app", "Ask every time", and "Don't allow", which removes the permission. With read access granted, Claude can read her calendar and identify free slots.

The same screen serves for tightening access later, for example by switching location to "Ask every time". Permissions for Health Connect, Android's health data platform, are managed separately from these app permissions.